Zero and null mean different things for the credential-type user counts in the Claude API's beta Get Connector Usage endpoint (`GET /v1/organizations/analytics/connectors`, Claude Enterprise plan, `read:analytics` scope). A 0 marks a bucket with no users on a day when credentialed requests or managed-token mint events (provisioning of a managed credential) were observed and attributed. Null appears when neither was observed, when the organization lacks managed-auth reporting, when attribution to the row is impossible, or for days before 2026-07-01, which are not backfilled. These rules govern both `managed_auth_distinct_user_count` and `individual_auth_distinct_user_count`.